**Q: I assumed that since we're protecting sensitive financial data, our OAuth and token questions would go to the MCP Financial Services Interest Group. A colleague says that's wrong. Who's right?**

Your colleague is right about the mechanics. OAuth flows, scopes, client registration and token handling are authorization protocol mechanics, and in the Model Context Protocol (MCP) community those belong to the Authorization IG (Interest Group). The Financial Services Interest Group (FSIG) treats them as out of scope. Your instinct is not baseless, though: identity and access control for sensitive financial data sit at the boundary between FSIG and the Authorization IG, which is why the two are related groups. A question about how a token is handled or a client is registered goes to the Authorization IG.